The `starting_at` parameter sets where a query to Claude Platform's Usage and Cost Analytics API (beta) begins, and neither `/analytics/usage` nor `/analytics/cost` lets you omit it. Its value has two lower bounds: no earlier than 2026-01-01, and no more than 456 days in the past. From that start, a single request can cover up to 31 days. When results are divided into one-minute (`1m`) buckets, the ceiling drops to 24 hours. Anything longer has to be split across several requests.